**RBAC Groups API: who can use it**

The RBAC Groups API is a part of the Claude API that is available to Claude Enterprise organizations only. That restriction covers its Update RBAC Group endpoint, `POST /v1/organizations/rbac_groups/{rbac_group_id}`, which changes a group's name. An organization that is not a Claude Enterprise organization cannot use this API. For those that can, one further limit applies to updates: groups provisioned by an identity provider (source type `"scim"`) cannot be modified via the API.